Availability of fallback credit, the token-based discount for retrying a refused Messages API request on another Claude model, is beta on every platform that offers it. Those platforms are the Claude API, Claude Platform on AWS, Amazon Bedrock, Amazon Bedrock (bedrock-runtime), Microsoft Foundry, and Claude Models on Google Cloud in both its Anthropic managed and Google managed forms. One difference applies: Amazon Bedrock, bedrock-runtime included, and the Google managed offering have no workspaces, so the token there is bound to your caller identity.